An Android app should neither handle the Zoom Video SDK key and secret nor generate its own session tokens, because both jobs are meant to stay on the server. What the app uses is a token that a backend endpoint has generated, and that token is the basis of session authentication in the Video SDK. The server-side-only rule appears among the important notes of the Zoom plugin's Android Video SDK skill, in Anthropic's knowledge-work-plugins GitHub repository.